Porting a drone-mapping service from Java to Rust, a developer reaches the step that saves the elevation plots Claude generates. A teammate's TypeScript viewer and a C# desktop client fetch the same plots, and each call is spelled a little differently.

The plots are files that Claude's code execution tool created in the Files API, and the SDK method that downloads them varies by language:

| SDK | Method |
| --- | --- |
| Java, Rust | `client.files().download()` |
| Python, TypeScript, Ruby | `client.files.download()` |
| C#, Go | `client.Files.Download()` |

Java and Rust share a form in which `files()` takes parentheses, so the port keeps that spelling. The TypeScript viewer uses lowercase names without those parentheses, and the C# client capitalizes both names. All of them correspond to `GET /v1/files/{file_id}/content`, and the files persist until deleted.